Educator wellbeing and practice were the two areas of impact that Anthropic planned to study in a pilot evaluation of Claude for Teachers, its product for U.S. K-12 educators. In its August 28, 2026 announcement, the company set the pilot for fall 2026 and said it would involve close work with teachers in the Detroit Public Schools Community District.